Citations tagged `verify`, as in `[web search — verify]`, have a higher risk of fabrication and come first in the checking order. Tags of this kind, `[EUR-Lex]` being another, identify each citation's origin. Every regulatory citation needs checking, since an AI model generated them without verification against primary sources. A reviewer confirms the pinpoint, currency and delegated or implementing acts in Westlaw, EUR-Lex or the firm's platform before anyone certifies or relies on the document. These warnings form the "Cite check" notice in the default AI impact assessment template of aia-generation, from the ai-governance-legal plugin in anthropics/claude-for-legal.